Three launch methods give each Claude Managed Agents session a sandbox of its own on infrastructure you control, under the beta self-hosted sandboxes feature. A spawn script is one and the SDK poller is another. The third is tied to a platform: where the sandboxes will run on Kubernetes, the method to use is the Helm chart.